# Checklist: Pointing the Pull Request Review Crew at Your Repository

Use this list before running the pull request review crew from anthropics/claude-quickstarts, a set of Claude agents that review pull requests, on a project of your own.

- **Your tests run under pytest.** The crew runs pytest and nothing else.
- **A `crew.toml` sits on the default branch.** This settings file tells the crew how to run your tests, which files no fix may edit, and where your project's rules live. All of its keys are optional, and `tinyshop/crew.toml` is an example.
- **The settings you want are on the base branch.** The crew reads them from there, so a pull request has no way to change the rules that judge it.
- **The machine holds no secrets in files.** The crew's commands can still read any file that your user can read, and the README therefore says to use a machine or CI runner without secrets in files.
- **`ripgrep` is installed if you use Claude Managed Agents.** That runtime is chosen with `CREW_RUNTIME=managed`, and its search tools depend on `ripgrep`.
- **A setup is chosen.** The `--setup` option picks one of six, for example `cheap` or `thorough`, and GUIDE.md says when to pick each.

With those in place, run this from the root of your repository:

```bash
python /path/to/pipeline.py --repo . --base origin/main --head HEAD
```

The crew writes its comment and `report.json` to `../crew-out`.